Halfway through a desktop task, Claude might reach a checkout page where a payment would go through. A person should confirm that step, just as they should a cookie acceptance, a terms-of-service agreement or any decision with meaningful real-world consequences. Account login information is best withheld from the model so that it can't be stolen. These two safeguards belong to the precautions for Claude Platform's computer use tool.